Whenever a high school history teacher wants quiz material from Claude, he asks something like, "What might be good to test students on for the French Revolution?" He then has to follow up to get usable quiz items.

The fix is to be direct, which concerns how a request to Claude is structured. Directness has two rules: use instructions, not questions, and start with a direct action verb such as "Write," "Create," or "Generate."

His question turns into a command by putting the verb first and naming the result: "Create five quiz questions about the causes of the French Revolution." Directness pairs with clarity, meaning simple language that says exactly what is wanted, and both matter most in the first line of the prompt.